# Code review: a prefill helper for Claude Opus 4.5

The Python SDK function under review calls the Claude Messages API and ends `messages` with a prefill, an `assistant` message that Claude continues.

```python
def ask(question):
    message = anthropic.Anthropic().messages.create(
        model="claude-opus-4-5-20251101",
        max_tokens=1,
        messages=[
            {"role": "user", "content": question},
            {"role": "assistant", "content": "The answer is "},
        ],
    )
    text = next(b.text for b in message.content if b.type == "text")
    return text.removeprefix("The answer is ")
```

**Blocking: trailing space.** On Claude 4.5 and earlier models, a prefill ending in whitespace returns a 400 error, and the error's `message` names the cause. Use `The answer is (`, which stops right before the letter so that Claude Opus 4.5 writes the letter first.

**Remove: `removeprefix`.** The response never repeats the prefill. With `The answer is (`, the `text` value is just a letter such as `C`. A caller who needs `The answer is (C` should concatenate instead:

```python
prefill = "The answer is ("
full_text = prefill + text
```

**Keep: `max_tokens=1`.** It suits a one-letter answer. Expect `stop_reason: "max_tokens"`, because the response ends after one token. Raise the limit for longer answers.

**On the two proposed follow-ups.** Adding `output_config.format` for structured outputs would break the call, since Claude 4.5 and earlier models return a 400 error when it accompanies a prefill. Setting `thinking.type` to `enabled` for extended thinking would raise no error on those models, yet it would have no effect here: the API treats thinking as off, and no `thinking` block is returned.